Which model ID belongs in a token counting request? The answer is the same one the application will send when it runs inference on that text. If production calls go to `claude-opus-5-6`, the counting call passes `claude-opus-5-6` too, and if the application moves to a different Claude model, the counting call should move with it. The reason is that the Claude API's `count_tokens` endpoint (`POST /v1/messages/count_tokens`) produces model-specific counts, each tied to the model named in the request.